A nightly script at a logistics firm copies each role's grants into an internal dashboard. Tomás, who maintains it, notices that no response ever contains more than 20 entries, even for roles he knows are larger.

That number is the default page size of the Claude API's List RBAC Role Permissions endpoint, a beta endpoint of the RBAC Roles API, which is available to Claude Enterprise organizations only. The optional `limit` query parameter sets how many items come back per page. It defaults to 20 when omitted and accepts values from 1 to 1000. Tomás asks for the maximum:

```bash
curl "https://api.anthropic.com/v1/organizations/rbac_roles/$RBAC_ROLE_ID/permissions?limit=1000" \
    -H 'anthropic-version: 2026-10-21' \
    -H "Authorization: Bearer $ANTHROPIC_API_KEY"
```

Since `limit` sizes a single page, his script still checks the response's `has_more` boolean to learn whether further results exist.